**Q: I run very long tasks in Claude Desktop on Claude for Government. What happens as one fills up? Do I have to start over in a fresh conversation?**

No, Claude continues. As a conversation or task grows long, Claude writes a summary of the earlier portion to free up space, then proceeds from that summary. Claude Desktop's name for this is compacting.

When it happens depends on the context window, meaning the amount of the conversation Claude can keep in view at once, counted in tokens (roughly a word or part of a word each). A 1M window, about one million tokens and available on some models, reaches compacting later than a 200K window of about 200,000 tokens. The larger window delays compacting, but a long enough conversation still gets summarized.